`DELETE /v1/environments/{id}` deletes an environment, the reusable container template used by Claude Managed Agents (beta) sessions. The `{id}` segment identifies the environment to remove, and the call returns HTTP status 204. Deletion is a separate operation from archiving, which has its own path ending in `/archive`.

```
DELETE /v1/environments/{id}
```